In the Claude API's list of user profiles, every entry shows `null` for Enterprise Frontier Safeguards, because lists do not report that program. Retrieving one profile, without a user-profiles beta header, shows its actual standing. A value appears there under either of two conditions: the platform's attestation for the program is in place on the profile, or the represented entity has applied to the program. Otherwise the retrieved profile also reads `null`. The field in question is `programs.efs`.